**Virtual Machine Platform** is a Windows optional feature that Cowork requires. Cowork is the agentic workspace in Claude Desktop, and it runs its commands in the app's own virtual machine. An administrator rolling out Claude Desktop to a Windows fleet for Claude for Government should confirm that devices meant to use Cowork have this feature. The Windows fleet checklist covers it along with the remaining Windows prerequisites.